`predefined_agents` appears in two places in an agent's `multiagent_20261001` settings, the multiagent type in the Anthropic Terraform provider for Claude Managed Agents. At `subagents.enabled.predefined_agents`, it lists the agents to which the agent can delegate. At `workflows.enabled.predefined_agents`, it lists the agents available to a workflow. The two settings share one shape, shown here for `subagents` with `...` standing for the list entries:

```hcl
subagents = { enabled = { predefined_agents = [...] } }
```